`safeguards_storage` sometimes has to be set to `none` before a partly saved Admin API workspace request is retried, in customer-owned storage for Enterprise Frontier Safeguards (EFS, beta on Claude Platform). The field is `safeguardsStorage` in Java and PHP and `SafeguardsStorage` in C# and Go. If a response says some changes might have been saved and others not, read its message. Set the field to `none` first if the message says so, then send the same request again. Changes already saved aren't repeated.